To help security teams shore up their defenses as AI changes the speed at which vulnerabilities are found and exploited, Anthropic wrote up lessons that its own security teams and researchers had drawn from securing real codebases and systems with frontier AI models. The company called the result an initial set of recommendations and promised updates as cybersecurity work continued at Anthropic and among its partners in Project Glasswing, the defensive effort built on Claude Mythos Preview. That guidance appeared under the title "Preparing your security program for AI-accelerated offense."